**Adding a `wag` credential with cURL**

`curl` can add a `wag` credential, the vault credential for workload authorization grants (beta) in self-hosted Claude Managed Agents, by posting to a vault's `credentials` path on your server. The path contains the vault ID, and `anthropic-beta` lists two betas.

```bash
curl -sS --fail-with-body "$ANTHROPIC_BASE_URL/v1/vaults/vlt_011CZkZDLs7fYzm3hXhGLUvx/credentials" \
  -H "x-api-key: $ANTHROPIC_API_KEY" \
  -H "anthropic-version: 2026-10-21" \
  -H "anthropic-beta: managed-agents-2026-04-01,self-hosted-2026-12-01" \
  -H "content-type: application/json" \
  -d '{
    "display_name": "Tickets",
    "auth": {
      "type": "wag",
      "mcp_server_url": "https://mcp.example.com/tickets",
      "scope": "tickets:read"
    }
  }'
```

Deployments with single sign-on send `Authorization: Bearer <token>` instead of `x-api-key`.